**`anthropic-version` and `anthropic-beta` on List Bundle Credentials**

`anthropic-version` and `anthropic-beta` are the two optional headers defined for List Bundle Credentials, the beta Claude API endpoint that lists a Claude Tag Bundle's credentials. The first is a string. The second is an array of `AnthropicBeta` values. Anthropic's example request for the endpoint sets them as follows:

```
anthropic-version: 2026-10-21
anthropic-beta: experimental-claude-tag-2026-10-21
```